**Practice problems: judging evidence about Claude API latency**

Each problem applies a ground rule of `/claude-api latency-optimize`, the claude-api skill's workflow for cutting time per completed task. "Eval" means the project's test of answer quality.

**1.** A teammate times a shortened prompt from her laptop and compares it with a baseline that the build server recorded last week. Is the comparison valid?

*Answer:* No. Claude API latency varies with traffic load and time of day, so an older number cannot serve as the baseline. The current setup and the change are timed beside each other in one run, on the same tasks and from the same client.

**2.** Someone argues that streaming is so widely used that it can skip testing. Does it?

*Answer:* It does not. Workloads differ, so streaming, caching and limits all face the same two checks as any other change: the eval must show that quality held, and a timing on this workload must show that the wait fell.

**3.** In one run, the change averages 5.9 s and the current setup 6.0 s, while repeats of either one wander by about half a second. What goes in the report?

*Answer:* "Can't tell", because the difference is inside the noise. If nothing else does better, "no changes recommended" is the honest finding, and both are legitimate outcomes.

**4.** The latency guide describes a request header one way, and a documentation page fetched a minute ago describes it another way. Which applies?

*Answer:* The fetched page. Availability, parameters, headers, limits and prices can change, so they come from a page fetched in the current session and not from memory or the guide. Each lever (a way of shortening the wait) names its row in the skill's list of live sources.